**Whose time limit wins**

Before a big on-sale date, a ticketing company has Claude run load tests in the background. Its loop always sleeps ten minutes when Claude pauses, even if Claude asked for 45 seconds.

Async tools on the Claude Messages API include a `wait` tool (type `wait_20261101`) declared with `max_wait_seconds`, and a wait call's input can carry `timeout_seconds`. Anthropic's Python sample for `claude-opus-5-6` holds the call, leaving it unanswered, for at most the smaller value:

```python
MAX_WAIT_SECONDS = 600  # passed as max_wait_seconds

limit = 0
if all(call.name == "wait" for call in calls):
    limit = MAX_WAIT_SECONDS
    for call in calls:
        timeout = call.input.get("timeout_seconds")
        if isinstance(timeout, int):
            limit = min(limit, timeout)
```

A timeout of 45 gives a 45-second limit, while 900 is capped at 600. A missing or non-integer timeout is ignored. If any of the response's `calls` isn't `wait`, the limit stays 0 and there is no hold. A hold also ends sooner if a running call finishes.